**Q: I assumed the MCP Registry's publisher tool was Mac and Linux only. Am I stuck on Windows?**

Windows has its own pre-built `mcp-publisher` binary, for both `arm64` and `amd64`. Run this in PowerShell:

```powershell
$arch = if ([System.Runtime.InteropServices.RuntimeInformation]::ProcessArchitecture -eq "Arm64") { "arm64" } else { "amd64" }; Invoke-WebRequest -Uri "https://github.com/modelcontextprotocol/registry/releases/latest/download/mcp-publisher_windows_$arch.tar.gz" -OutFile "mcp-publisher.tar.gz"; tar xf mcp-publisher.tar.gz mcp-publisher.exe; rm mcp-publisher.tar.gz
```

It sets `$arch` from the process architecture, downloads `mcp-publisher_windows_$arch.tar.gz` with `Invoke-WebRequest`, extracts `mcp-publisher.exe` with `tar`, and deletes the archive. One step remains manual: move `mcp-publisher.exe` into a directory that is in your PATH. After that, `mcp-publisher --help` confirms the install. The MCP Registry itself is in preview.